Remote, according to its listing in the Claude marketplace on claude.com, operates global employment. The listing names six areas that this covers: contracts, payroll, compliance, legal entities, org structure, and time off. Remote refers to these together as infrastructure, and its connector, Remote MCP, is presented in the same listing as the way for an AI tool to connect to it.